**Gross or Net: PayPal, Square and Stripe Compared**

The month-end-prep skill in Anthropic's Small Business plugin relies on a settlements reference that lists the fields to read for each payment processor. The three processors report amounts in different ways.

| | PayPal | Square | Stripe |
|---|---|---|---|
| Record | Transaction History or Settlement report | Payouts, each covering 1–2 business days of sales | Payouts, plus the balance transactions within each one |
| Identifier | `transaction_info.transaction_id` | `id` | `id` |
| Date field | `transaction_info.transaction_initiation_date` (when the transaction occurred) | `arrived_at` (date the funds landed in the bank account) | `arrival_date` (Unix timestamp of the bank arrival date) |
| Amount field | `transaction_info.transaction_amount.value`, gross, positive for money in | `amount_money.amount`, net, in cents | `amount`, net, in cents |
| Fee | `transaction_info.fee_amount.value`, negative | Already deducted | Already deducted |

PayPal's report shows the gross amount and the fee as two separate values, and it also carries `payer_info.email_address`, the customer email, which helps with matching. The Square fields come from the Square Payouts API, and the Stripe fields come from the payout objects that the Stripe connector returns.

Square and Stripe both remove their fees before paying out, so a single figure already represents the net payout. That figure is compared with the net bank deposit recorded in QuickBooks and never with the gross total of sales.

Each payout also has a `status` field, and the accepted value is written differently for the two processors. Reconciliation uses only Square payouts marked `PAID` and only Stripe payouts marked `paid`.